Idle connections are dropped by some networks after an amount of time that varies. For a non-streaming Claude API call with a large `max_tokens`, such a drop can mean a failure or timeout with no response from Anthropic. To avoid this, do not pair a high `max_tokens` with a plain call. Long-running work, above all anything past 10 minutes, is better sent through the streaming Messages API or the Message Batches API.